Error handling that watches only HTTP status codes catches a schema mismatch on Amazon Bedrock but misses it elsewhere. When Claude Sonnet 5.6 or Claude Opus 5.6 produces output that never fits the requested schema, Bedrock reports the failure as a 400. On the Claude API the response is a 200, and the failure shows in the response body. The signal to test for there is `stop_reason: "schema_enforcement_failed"`.